**`/status` in Claude Code shows me an `Anthropic base URL` row. Does that change how I call `claude-security`?**

It does. When `/status` shows a base URL row, give that URL to the Claude Security plugin's `claude-security` command along with the provider value:

```bash
claude-security --provider anthropic --model-base-url https://models.example.com
```

Substitute the URL from your own row. Be aware that passing a base URL means your credential can go to that host. For `Anthropic base URL`, export a credential that the host itself issued: put a bearer token in `ANTHROPIC_AUTH_TOKEN`, or an API key in `ANTHROPIC_API_KEY`.

If the command refuses the URL, run the scan in a Claude Code session instead. These two flags are for sandboxed scans on Linux; on Windows, `--no-sandbox` replaces both.